**Building up a messages list for the Claude API in Python**

A conversation sent to the Claude API is assembled as a list of dictionaries, each holding a `role` and a `content`. Appending `{"role": "user", "content": text}` records a user turn, while appending `{"role": "assistant", "content": text}` records an assistant turn. Claude Academy's "Building with the Claude API" course wraps those two operations in helpers named `add_user_message` and `add_assistant_message`:

```python
def add_user_message(messages, text):
    user_message = {"role": "user", "content": text}
    messages.append(user_message)

def add_assistant_message(messages, text):
    assistant_message = {"role": "assistant", "content": text}
    messages.append(assistant_message)
```